A `400` from the Datadog API can come from a body wrapped the wrong way, in either direction: the `{"data": ...}` wrapper left off where it is expected, or added where a flat `{"filter": ..., "page": ...}` body is expected, as with v2 logs and events search. That wrapper is the JSON:API envelope. The advice from the datadog plugin's `datadog-api` skill in Anthropic's claude-tag-plugins repository reads: "When you get a `400`, check whether you're missing or over-including the envelope."